**Sticky comments that fail to update**

Sticky comments that don't update properly can be traced to a custom `github_token` in the workflow. They look for the username claude[bot], and a custom token replaces the built-in authentication that produces that username. Working updates therefore depend on running with claude[bot] authentication. The limitation applies to the `use_sticky_comment` feature of Claude Code Action, the GitHub action `anthropics/claude-code-action`.